Commitment durations for Priority Tier on the Claude API come in four lengths: 1 month, 3 months, 6 months, and 12 months. The duration sits beside the input tokens per minute, the output tokens per minute, and the model version as a term of the commitment. Anthropic no longer sells new commitments, so these lengths describe existing contracts only, and an organization holding one can use Priority Tier through its contract end date.